**Q: A colleague told me the IP Allowlist API works for any organization that uses Claude. Ours is managed through a cloud provider, so I assume we're covered too?**

Your colleague overstated it. The IP Allowlist API, which includes `GET /v1/organizations/ip_allowlist` for reading an organization's allowed IP ranges, is available to two kinds of organization: Claude Enterprise and Claude Console. Organizations managed through a cloud provider are excluded, so yours can't use it.

Even for the two supported types, the API is still in beta. A Claude Enterprise or Claude Console organization has to be enabled for the beta and must send `anthropic-beta: admin-ip-allowlist-2026-10-22` on every request; otherwise the endpoint returns `404`.